The Salesforce MCP server has to be turned on before the Salesforce MCP connector can be configured in Claude. The organization's Salesforce admin turns it on by following Salesforce's setup guide. That admin then sends the Claude admin two values from the External Client App: its consumer key and its consumer secret. Both are needed to connect Salesforce in Claude, the beta plugin that brings Salesforce data and workflows into Claude.